**`find` (Claude API beta browser toolset)**

The `find` action, whose input type is `BetaBrowserFindInput`, belongs to the beta browser toolset of the Claude API. It looks for elements on a page that match a natural-language description, such as "search bar" or "add to cart button". The result holds up to 20 matches, and those matches come with element references, the identifiers that other browser actions use to point at an element.

```json
{
  "type": "tool_use",
  "id": "example_id_4",
  "input": { "query": "add to cart button" },
  "name": "find",
  "toolset_name": "browser"
}
```